**`ClassName(field=value)` in the Python Agent SDK**

The `ClassName(field=value)` call syntax constructs both kinds of types in the Python Agent SDK: classes decorated with `@dataclass` and classes defined with `TypedDict`. What comes back differs. Only a dataclass, such as `ClaudeAgentOptions`, yields an object with attributes. Calling a `TypedDict` class such as `ThinkingConfigEnabled` the same way yields a plain dict that is read by key.

```python
options = ClaudeAgentOptions(permission_mode="acceptEdits")
options.permission_mode  # dataclass: attribute access

config["budget_tokens"]  # ThinkingConfigEnabled: key access
```